A clock marker such as `[elapsed 252s]` tells a Claude API agent how many whole seconds have passed. The developer's agent loop adds one before every request, the first included, at the end of the newest `user` message. Markers from earlier requests are not removed or rewritten, because leaving them in place lets the cached prefix match on the next request. Nothing in the system prompt changes. Anthropic measured this format with Claude Opus 5.5, paired with a sentence telling the agent that time matters.